Plugin auto-connect is a Claude beta feature that Anthropic announced in the Claude changelog on November 3, 2026. On eligible plans, a plugin that an admin has set up connects automatically when a member with a matching email logs in to Claude. The member sees no sign-in page and does not need to re-authorize. One condition applies on the plugin's side: its MCP server has to accept Claude as a trusted issuer, or the automatic connection does not work.